**When a command gets the user's full access despite sandboxing**

Even with Bash sandboxing turned on in Claude Code, some shell commands can read, write and connect exactly as the user can, with no sandbox limits on files or on hosts (websites and servers). This happens when the command matches a pattern listed in `sandbox.excludedCommands`. A broad pattern frees more commands than intended, so narrow patterns are the recommended practice for that list.